Deep into a long chat about her fantasy novel, a writer fears she will hit the limit and have to start over. She has been copying her own recaps into a text file in case that happens.

Compaction covers this situation in her chat with Claude. When the context window, the maximum amount of material the model can hold, gets close to full, the app asks Claude to summarize the entire conversation so far. That summary takes the place of the earlier context, and she carries on in the same conversation.

One caution applies. Compaction is a summarization technique, so details may be dropped along the way. A minor character's eye color or an exact line of dialogue might not survive the summary. If such a detail matters afterward, she can state it again so that it is back in context.